Developers who want accessibility tooling for a coding agent can find an offering from Deque among the plugins in the Claude marketplace on claude.com. The listing introduces it with the words "Deque's accessibility toolkit for coding agents" and provides an "Add to Claude" link. The name of this plugin is Axe Accessibility.